**What a Claude Code hook is**

A hook in Claude Code is a custom shell command, written by the user, that executes automatically when a targeted event occurs during a session. The event might be Claude preparing to write a file, or the user submitting a prompt. Hooks can intercept actions before they execute, inject context for the agent, automate approvals, or block operations before they happen.

Hooks run in the user's local environment, with the user's own permissions. A hook learns about the event that triggered it through stdin, and it reports back through exit codes and stdout. This arrangement lets a developer control how Claude Code behaves without modifying the tool itself.

Anthropic's article "Claude Code power user customization: How to configure hooks", dated December 11, 2025, groups the problems that hooks solve into three categories. The first is repetitive manual work, such as running a formatter after every file change or approving `npm test` yet again. The second is project-specific rules: a hook can block dangerous commands, validate file paths before writes, or check naming conventions, and these guardrails run every time rather than only when someone remembers to check. The third is dynamic context, such as the current git status, a TODO list or sprint priorities, which hooks supply to Claude without the user repeating it.

The article is written for developers who already know Claude Code basics. It covers advanced configuration: the eight hook types, when to use each one, how to configure them, and how to debug them when things go wrong.